**Connectors on a Claude plugin's page**

On claude.ai and in Cowork, the **Connectors** list on a plugin's page shows the remote MCP (Model Context Protocol) server that the plugin references in its `.mcp.json` file. Each user adds or connects the server there and signs in through the server's OAuth flow. Claude Code works another way: it loads the server with the plugin.